**I'm filling in a "who does what" table for our MCP tunnel. Which rows go in Anthropic's column?**

Three rows, under the shared responsibility model for MCP tunnels in Claude Enterprise. Anthropic is responsible for:

1. Restricting tunnel access so that only Anthropic can send requests.
2. Validating your server certificate against your certificate authority (CA) before it sends requests to your proxy, the component in your network that forwards them to MCP servers.
3. Sending Claude's requests only to tunnels that your organization owns.

Add a caveat to the first row. Despite that restriction, a system between Anthropic and your proxy can send its own requests to the proxy, so each MCP server must authenticate its callers. Requiring OAuth on those servers goes in your column.